**Pull request review: the setup notes for a Go service that calls Claude through Google Cloud**

The author added these lines to the service's setup notes:

```text
Offering: Claude Models on Google Cloud (Anthropic managed)
Client:   googlecloud.NewClient()
Step 1:   Install the Go SDK
Step 2:   Send a first request
Guide:    https://platform.claude.com/docs/en/build-with-claude/claude-models-on-google-cloud/google-managed
```

**Comment on the first two lines.** These agree with each other. Anthropic managed is the offering in which Anthropic operates the Claude API, and `googlecloud.NewClient()` is its Go client. The Google managed offering, in which Google operates Claude models as part of Google Cloud's Agent Platform, uses `vertex.WithGoogleAuth()` in Go.

**Comment on the steps.** This sequence was borrowed from the wrong offering. SDK installation is the opening move for Google managed, whereas Anthropic managed opens with setting up your account. The two paths do arrive at the same place, a first request. Please insert account setup at the top. The SDK line can stay below it, because both offerings use the Anthropic SDK for your language.

**Comment on the link.** The address ending in `google-managed` is the guide for the Google managed offering, and it deals with installing an SDK and making a first request there. A new teammate needs the Anthropic managed guide, which explains how to set up the account and how to make the first call.

Suggested replacement:

```text
Offering: Claude Models on Google Cloud (Anthropic managed)
Client:   googlecloud.NewClient()
Step 1:   Set up the account
Step 2:   Install the Go SDK
Step 3:   Send a first request
Guide:    https://platform.claude.com/docs/en/build-with-claude/claude-models-on-google-cloud/anthropic-managed
```